**The Build stage in the AI-native SDLC**

Build, in Claude Academy's AI-native SDLC playbook, is the stage where AI generates both the tests and the code. Institutional knowledge is maintained as `CLAUDE.md` files and skills, which are versioned and machine-readable. The traditional software development lifecycle (SDLC) works differently: tests and code are handwritten, and documentation gets written after the main development has happened.